A postdoc in cell biology keeps postponing AI training because she never has a free hour. What she does have are short gaps: a centrifuge spin, an incubation step, a few minutes before lab meeting. She also knows that she forgets whatever she only watches.

The Claude Academy course AI Fluency for Scientists (beta) suits that schedule. Each lesson takes 2 to 7 minutes, so a single lesson fits inside a ten-minute wait. Most of the lessons are hands-on exercises in Claude, which means that she practices instead of only reading. She should have Claude open when she sits down for a lesson, since most of the 40 lessons will ask her to try something in it.